**Does `"allowMobileSimulatorToolsOutsideSandbox": "true"` work, quotes and all?**

No. This managed setting for the Claude desktop app is a Boolean, and only the Boolean `true` has any effect. Drop the quotes around the value in `managed-settings.json`:

```json
{
  "allowMobileSimulatorToolsOutsideSandbox": true
}
```

This lets Claude use its tools for the iOS Simulator pane where managed settings require the sandbox (`sandbox.enabled` is `true` and `sandbox.allowUnsandboxedCommands` is `false`). Builds and apps started with those tools then run outside the sandbox. By default the key is unset, so Claude's simulator tools can be off under a required sandbox. You need Claude Desktop v5.1231.0 or later; the Claude Code terminal CLI ignores the key.